**Q: A colleague told me the Adspirer plugin for Claude only does plain Google search campaigns and can't touch Performance Max. Is that so?**

Your colleague is mistaken. The Google Ads coverage of the Adspirer Ads Agent plugin includes Performance Max alongside search campaigns, and it also extends to asset management and ad extensions. Adspirer's listing in the Claude marketplace even uses Performance Max in one of its sample requests: "Create a Google Performance Max campaign for luxury watches targeting New York with a $50/day budget". Google Ads is one of four platforms that the plugin manages through natural language, the others being Meta Ads, TikTok Ads and LinkedIn Ads.